**Phase retrospectives in a Claude Enterprise rollout**

A brief retrospective is an exercise that Anthropic suggests considering at each phase of a Claude Enterprise rollout. It asks three questions:

- What use cases emerged?
- What barriers remain?
- What should change for the next phase?

The retrospective is one of the feedback loops recommended for sustaining momentum, alongside user surveys, champion roundtables, and usage analytics reviews.